A Bedrock bearer token is a credential that authenticates Claude requests on Amazon Bedrock's `bedrock-runtime` endpoint in place of AWS credentials. It suits corporate environments in which a team needs Bedrock access without the work of managing AWS credentials, IAM roles or account-level permissions. The token can be supplied through the `AWS_BEARER_TOKEN_BEDROCK` environment variable or passed to an Anthropic SDK client.